**Q: So every session gets its own Durable Object in the claude-quickstarts Cloudflare Worker demo? And what does that object actually do?**

That's correct. The class is `SandboxRunner`, defined in `src/runner.ts` of the Cloudflare Worker self-hosted sandbox demo in anthropics/claude-quickstarts, and there is one such Durable Object per session. It has three jobs. It runs the TypeScript SDK's `toolRunner()` detached, using `ctx.waitUntil`. In parallel, it heartbeats the lease on the work item that was claimed for the session. When it exits, it force-stops that work item. The heartbeat and force-stop appear in the demo's own code because the lower-level `SessionToolRunner` leaves both to the developer.